**Covering a domain and its subdomains**

A request to `example.com` does not receive a vault secret when the only listed host is `*.example.com`, because that wildcard covers subdomains and leaves out the bare domain. Non-wildcard entries match just the exact request host, so `example.com` alone would miss `api.example.com`. Reaching both takes two entries in `allowed_hosts`, the host list used by `limited` networking on a Managed Agents `environment_variable` vault credential in the Claude API beta.

```json
{
  "type": "limited",
  "allowed_hosts": ["example.com", "*.example.com"]
}
```